**Avoiding cache writes that are never read**

Many Claude API workloads send a fixed preamble followed by text that appears only once, for example freshly retrieved rows. Writing to the prompt cache costs a premium, so caching those rows wastes money on every call. The breakpoint belongs where the shared part ends, with the unique part left unmarked. A top-level `cache_control` field cannot do this, since automatic caching targets the last cacheable block, past the unique text. The fix is an explicit breakpoint, meaning a marker on a chosen block.

```json
"content": [
  {"type": "text", "text": "<fixed preamble>", "cache_control": {"type": "ephemeral"}},
  {"type": "text", "text": "<rows retrieved for this request>"}
]
```